While researching support for a language-tutoring app that runs on Vertex AI, a developer finds two nearly identical product names in Anthropic's docs and cannot tell which one describes his deployment.

The parenthesis distinguishes them. "Claude Models on Google Cloud (Google managed)" is the name the docs give to Claude on Google Cloud Vertex AI. "Claude Models on Google Cloud (Anthropic managed)" is a separate offering, and its feature availability is described separately from Vertex AI's.

His app is on Vertex AI, so the Google managed material applies. There, for example, web search is limited to the basic `web_search_20250305` tool, and web fetch is not supported. Those statuses describe Vertex AI; anyone evaluating the Anthropic managed offering should check that offering's own availability information.